With `param.Override[T](any)`, the Anthropic Go SDK sends a value of your choosing in place of a struct of type `T`. The replacement covers the entire struct, so the example below puts the number 12 where an object would normally appear (`FooParams` is a placeholder type). Adding or changing single keys in the request body is a job for `SetExtraFields`, which should receive trusted data only.

```go
custom := param.Override[anthropic.FooParams](12)
```